*After Section switched its focus to AI in 2023, what did it actually start doing for companies?*

Three kinds of work came out of the early 2023 pivot, according to Anthropic's case study on Section. The company began helping clients build their AI transformation plans, which set out how a business will adopt AI. It also upskills a client's workforce on AI, meaning it trains employees to use the technology. And it redesigns high-impact workflows so that they leverage AI. This evolution took place over roughly two years following the pivot, moving Section from its origins as a leadership training provider to an AI workforce transformation company.